**I run a website and also build ML models. Where can I read Anthropic's position on web crawling, on training with what Claude generates, and on government data requests?**

Each of the three has its own article in the "Privacy and legal" collection of the Claude Help Center at support.claude.com. As a site owner, start with "Does Anthropic crawl data from the web, and how can site owners block the crawler?". Your training question is the subject of "Can I use my Outputs to train an AI model?". Government requests are addressed in "What is Anthropic’s policy for handling governmental requests for user information?".